Status 429 from `POST /v1/organizations/users/{user_id}/sign_out`, the beta Admin API sign-out for Claude Enterprise members, means that the organization is over the rate limit that Admin API endpoints share. Sign-out isn't given a limit of its own. The response includes a `retry-after` header, which says when the request can be tried again.